**The auto mode denial message in Claude Code**

Auto mode in Claude Code uses a permission classifier to review actions, and the auto mode denial message is what Claude receives when one is denied. Claude Code 2.1.281 (September 23, 2026) improved that message. The aim was for Claude to treat a denial as covering the outcome of the action, not only the exact command that had been refused. A differently worded command reaching the same result was therefore meant to fall under the same denial.